A marketing manager sponsoring a new analytics subscription asks what legal's review memo will contain and which part she should read.

For the saas-msa-review skill in Anthropic's claude-for-legal repository (commercial-legal plugin), the output uses the vendor-agreement-review memo structure, which already carries the privilege header, with a SaaS-specific section added after the standard playbook checks. The template has a Bottom line (can sign, need to fight for X first, or walk, with a one-sentence why) and a part on AI and machine learning rights. The SaaS findings start with auto-renewal: renewal date, cancel-by date, renewal price mechanism, playbook fit and a flag for the renewal-tracker skill. Price escalation follows, then data exit, which the template calls the one the business owner should read. SLA findings are skipped if the service is not business-critical. Subprocessors and service changes complete the memo.